**`--workspace-id`: header setter globally, target on Admin API commands**

`--workspace-id`, used as a global flag of the `ant` CLI, sends a `wrkspc_...` workspace ID in the `anthropic-workspace-id` header. It serves Claude API keys scoped to the organization, and setting `ANTHROPIC_WORKSPACE_ID` has the same effect. Admin API commands define a `--workspace-id` of their own, which names the workspace they manage.

```bash
ant models list --workspace-id wrkspc_...
```